**When the audit-xls skill finishes checking a spreadsheet, what does its output actually look like?**

It produces a findings table. The audit-xls skill, part of the earnings-reviewer agent plugin in Anthropic's GitHub repository anthropics/financial-services, tells Claude to report each problem it finds as a row under seven columns:

| # | Sheet | Cell/Range | Severity | Category | Issue | Suggested Fix |
|---|---|---|---|---|---|---|

Each row therefore numbers the finding, locates it by sheet and by cell or range, grades how serious it is, groups it into a category, describes what is wrong, and proposes a remedy. This table is the report for an audit of a selected range, a single sheet or a whole workbook.